A solo founder starts a long task in Claude Code and leaves to run errands. He would like his phone to alert him, and he would like to run a few session commands from it too.

Claude Code 2.1.110 added a push notification tool that lets Claude send mobile push notifications. It has two conditions, and both must hold: Remote Control is enabled, and the "Push when Claude decides" config is enabled.

Remote Control clients are the mobile and web clients, and the same release made three more commands work from them:

```
/context
/exit
/reload-plugins
```

With both options turned on before he leaves, he can receive a notification on his phone and run any of those three commands from it.